**Files API for PDFs: when it fits**

The Files API lets you upload a PDF and then point Claude to it by its `file_id` in Messages API requests. It suits two situations: a PDF that you will use repeatedly, and a case where you want to skip the overhead of base64-encoding the file into the request. Availability depends on the platform. Amazon Bedrock and the Google-managed Claude Models on Google Cloud take base64 sources only, and Microsoft Foundry needs a Hosted on Anthropic deployment for `file_id` sources.